**Checkpoints start with an "origin" line. Do I need to tell `axt-verify` which origin to expect?**

Not separately. An origin is the fixed name of your organization's Access Transparency transparency log (in beta), in the form `axt.anthropic.com/<your organization UUID>`. `axt-verify` derives it from the UUID you pass with `--org` and rejects any checkpoint whose origin line is different.

That makes the UUID the value to get right. Take it from the Claude Console, never from the Compliance API responses you are verifying. The Organization page is at `platform.claude.com/settings/organization`. For a child organization, first switch to it in the account menu at the bottom of the Console sidebar, or find it in the parent organization's list of organizations.